**Who archives and who runs commands when a tunnel is compromised**

Archiving a compromised MCP tunnel and saving its logs are the two starting points of the response in Claude Enterprise, and two people take them up together. Commands in every cluster and host, beginning with the log capture, belong to the engineer who runs the stack. Past that capture, the engineer's work is limited to archived tunnels, with the check of each tunnel as the only exception. The archive step, and every other step that names the role, belongs to an Owner or Primary Owner.